Microsoft Foundry offers Claude's search results feature through the Messages API, with all models available. The feature uses `search_result` content blocks, which let Claude cite your own text by the source and title that you provided. In the Messages API, the blocks can go in a tool result or directly in a user message. Managed Agents has no listing for search results on Microsoft Foundry.